**Q: Our analysts already use the `gl-reconciler` Cowork plugin. Am I right that the managed-agent version is the same agent and not a separate rewrite?**

Yes. In Anthropic's anthropics/financial-services repository, the GL Reconciler managed-agent template has the same source as the `gl-reconciler` Cowork plugin. What the template's directory, `managed-agent-cookbooks/gl-reconciler`, adds is the Managed Agent cookbook for deploying that agent through `POST /v1/agents`. The repository ships every agent both ways: as a Cowork plugin that analysts install, and as a Claude Managed Agent template that a platform team deploys behind its own workflow engine. Each template directory is a deploy manifest that references the canonical system prompt and skills from the matching plugin.